On a library's reading-recommendation screen, the developer grabs the `text` value from the event that announces a new piece of Claude's reply and always gets an empty string. That is the expected shape of a Claude Messages API stream, the Server-Sent Events returned when a raw HTTP request sets `"stream": true`. A text block starts empty, and its words come afterwards in `content_block_delta` events:

```
event: content_block_start
data: {"type":"content_block_start","index":0,"content_block":{"type":"text","text":""}}

event: content_block_delta
data: {"type":"content_block_delta","index":0,"delta":{"type":"text_delta","text":"Hello"}}

event: content_block_stop
data: {"type":"content_block_stop","index":0}
```

The screen should take its text from `delta.text` when the delta's type is `text_delta`. All three block-level events, `content_block_start`, `content_block_delta` and `content_block_stop`, carry an `index` field, shown here as `"index":0`. The app can therefore open a text buffer for that index at the start event, append each delta to it and close it at the stop event.